Claude-powered artifacts, which are artifacts that interact with Claude through an API, were used by early users for work tasks as well as games and tutoring, according to Anthropic's July 25, 2025 article. The list included data analysis apps where users upload CSVs and ask follow-up questions in natural language, writing assistants covering everything from scripts to technical documentation, and agent workflows that orchestrate multiple Claude calls for complex tasks.